The "Construction Patterns" file of the math-olympiad skill, `known_constructions.md` in the math-olympiad plugin of anthropics/claude-plugins-official, restricts itself to technique. Its opening describes the contents as methodological patterns with "No specific problem answers." A closing heading, "Avoid: storing specific answers here", repeats the rule and tells anyone editing the file what to do about violations: "If you find yourself writing 'the answer to Problem X is Y,' delete it."